**Q: I listed a single path under `urls` for our authorization server. That confines my self-hosted Claude Managed Agents server's MCP traffic to that path, correct?**

No. In a workload authorization grants (beta) setup like this one, `urls` doesn't restrict where MCP requests can go:

```yaml
agent_identity:
  wag:
    authorization_servers:
      - issuer: https://login.example.com
        urls:
          - https://mcp.example.com/tickets
```

Anyone who can save an agent or start a session can make your server send MCP requests to any path on the hosts and ports you've allowed. If `mcp.example.com:443` is in `mcp.allowed_hostnames`, paths other than `/tickets` on that host and port are reachable too. Judge what you allow by the whole host and port.